A support engineer named Tomás is reading logs from an internal tool that test-uploads zipped plugin collections before they reach claude.ai. The log line says only "403", and he cannot tell which problem occurred.

The tool calls Validate Plugin Marketplace Archive, `POST /v1/organizations/plugin_marketplaces/validate_archive` in the Claude API, and it throws away the response body. When this endpoint returns one of its specific errors, the code is in that body, as the value of `error.details.error_code`. The value is `unsupported_charset` with status 400 or `sandbox_egress_restricted` with status 403.

Tomás changes the tool to parse the body and log `error.details.error_code` beside the status. The call needs an Admin API key with the `read:plugins` or `write:plugins` scope. It works for Claude Enterprise organizations only, and not for Claude Platform (Claude Console) organizations or those with HIPAA readiness enabled.